**Slower updates without stepping backwards**

Noor, a data engineer, depends on a Claude Code feature that arrived days ago. She wants more conservative updates from now on, but she worries that the switch will roll her back to a build that lacks the feature.

The `minimumVersion` setting is built for this. It sets a floor: background auto-updates and `claude update` both refuse to install any version lower than it. If Noor sets `minimumVersion` to the version she currently runs while moving her native installation to the `"stable"` release channel, the downgrade that stable might otherwise cause cannot happen, and she stays put until stable offers something newer.

The floor applies to updates alone. It does not prevent Claude Code from starting. Refusing to start outside a version range is the job of the managed settings `requiredMinimumVersion` and `requiredMaximumVersion`.